# Decision guide: what happens when the model changes in Claude Code and Claude Tag

Claude Code releases 2.1.288 and 2.1.290 changed several behaviors tied to model choice. Find the situation that matches.

**A background session is busy and needs a different model or effort level.** Send `/model` or `/effort` from `claude agents`. As of 2.1.290 the command takes effect right away, with no confirmation, instead of when the turn ends, and `/rename` behaves the same way. If the session is waiting on a `/loop` scheduled wakeup, 2.1.290 leaves it running through updates and low memory, where a restart or shutdown could silently lose the wakeup.

**Two models need different auto-compact windows.** Set each with `/autocompact`. Release 2.1.288 made that command save the window per model, so switching models does not overwrite another model's setting. That release also shortened `claude project purge` to `claude purge`, with the old name still working and printing a notice.

**`ANTHROPIC_DEFAULT_SONNET_MODEL` is pinned and auto mode is in use.** From 2.1.288, the client-side auto mode classifier ignores a pin that names Claude Sonnet 5.5 or Opus 5.5 and uses Claude Sonnet 5 instead. When a conversation grows too long for this safety classifier to review, the conversation is compacted rather than having every tool call prompt or fail.

**A Slack thread should run in fast mode.** Claude Tag gained this in the 2.1.290 changelog. Mention Claude with `!fast`, which moves the thread to Opus if needed, and use `!fast off` to switch back. Replies show (fast) while it is on.